**MCP Security Interest Group**

The Security Interest Group (Security IG) is an Interest Group in the Model Context Protocol (MCP) community and serves as the first stop for security topics that are specific to MCP. It vets three kinds of incoming material: threats, security-relevant proposals and questions about disclosure. Once a topic has been validated, the Security IG routes the work to its owner, which is either a Working Group or an SEP (an MCP proposal, such as SEP-1913).